A QA team has Claude click through a desktop point-of-sale application to catch broken screens. After the team switches its model to Claude Sonnet 5.6 on Claude Models on Google Cloud (Anthropic managed), requests carrying the `computer_20251124` tool are rejected, and someone suspects that desktop control is missing from the platform.

The feature, computer use, does work on this Anthropic-operated platform. The problem is the tool version. Claude Fable 5.2, Claude Mythos 5.2, Claude Opus 5.6 and Claude Sonnet 5.6 all reject `computer_20251124` here. The fix is to use `computer_toolset_20260801` instead.

Beyond those rejections, which computer use tool versions Claude Models on Google Cloud (Anthropic managed) accepts is unconfirmed. If the team pairs another model with a tool version, it should check the documentation and test that combination before building its test runs on it.